**Q: New to the Claude Agent SDK here. Do I really need a handler for every message type, or can I ignore most of them?**

You can pick based on what you're building. Three common cases:

- **Final results only:** handle `ResultMessage`. It gives you the output, the cost, and whether the task succeeded, failed or hit a limit.
- **Progress updates:** handle `AssistantMessage`, which shows what Claude is doing each turn and which tools it called.
- **Live streaming:** handle `StreamEvent`. These messages arrive in real time, but only after you enable partial messages with `include_partial_messages` in Python or `includePartialMessages` in TypeScript.

A script that prints a project summary can get by with `ResultMessage`. An interface that lists tool calls as the agent works would add `AssistantMessage`.